**Our whole channel needs Claude to reach another service. Can I hook that up myself, or does each person have to?**

Neither. In Claude Tag, the way to change what sessions can reach for everyone is to ask an admin to add a connection, which links the Slack channel to an external service and holds that service's credentials. Once the admin adds it, the change applies to every session in the channel, so teammates don't repeat the setup. Configuring the service in your local Claude Code setup won't help the channel, because Claude Tag sessions run in a sandbox that can't read your machine.